A woman who makes soap and candles has forty products and a weekend fair coming up. She has a spreadsheet of names and prices and a pack of Avery sticker sheets in a drawer, and she wants each item to carry a scannable code with its name and price printed beside it.

Barcode Generator, a plugin listed on the Claude marketplace at claude.com/marketplace/plugins/barcode-generator, is built for this job. It takes a list of products or things and turns it into barcode labels to print, with names and prices on them. The labels can go onto Avery sheets, plain paper or a label printer, so her sticker sheets are covered, and so is ordinary paper if the sheets run out. To get it, she opens the plugin's marketplace page and uses the Add to Claude link, then supplies her product list.